A teammate mentions a Claude model by its friendly name, and a config file needs the matching string. Lowercasing the name and adding hyphens would be constructing an ID, which is never safe: the Claude API returns an error for an incorrect one. The exact published ID has to be looked up, choosing the alias if the model has one. The Models Overview page has the latest information, and so does the Models API, which the Anthropic Python SDK queries like this:

```python
for m in client.models.list():
    print(m.display_name, m.id)
```